Three setup problems can leave chat and session tag values blank on all rows of a report from the Usage and Cost Analytics API on Claude Platform (beta header `analytics-usage-cost-2026-08-24`). The tag may not be allowed on chats and sessions. The code may look somewhere other than `claude_apps`, or spell the key differently from its stored form. Or the request may lack the grouping `tags.claude_apps[<key>]`. These checks apply when `tags.claude_apps` is `null` throughout; rows without a value among rows that have one are expected.